# Choosing how an agent's tool loop relates to a message thread

Anthropic's SDKs include a beta tool runner, and the Claude Messages API offers message threads (beta, header `message-threads-2026-08-12`), which store a conversation so that later requests carry only new messages. There are three ways to combine them.

**You have no preference.** Create the runner normally. It uses a thread by default.

**You already hold a thread helper.** Build the runner from it so that the tool loop runs on that thread.

**You want ordinary, unthreaded requests.** Turn the default off at creation.

| SDK | On an existing thread | Without a thread |
| --- | --- | --- |
| Python | `thread.tool_runner()` | `tool_runner(..., thread=False)` |
| TypeScript | `thread.toolRunner()` | `toolRunner({ ..., thread: false })` |
| C# | `thread.ToolRunner(tools)` | `ToolRunner(parameters, tools, thread: false)` |
| Go | `thread.NewToolRunner(tools)` | `BetaToolRunnerParams{DisableThread: true}` |
| Java | `thread.toolRunner()` | `ToolRunnerCreateParams.builder().thread(false)` |
| PHP | `$thread->toolRunner()` | `toolRunner(..., thread: false)` |
| Ruby | `thread.tool_runner` | `tool_runner(..., thread: false)` |

Holding the helper yourself gives you its accessors. The full conversation is `thread.messages` (C# `thread.Messages`, Go `thread.Messages()`, Java `thread.messages()`, PHP `$thread->messages()`). The response `id` for the next continuation is `thread.previous_message_id` (TypeScript `thread.previousMessageId`, C# `thread.PreviousMessageID`, Go `thread.PreviousMessageID()`, Java `thread.previousMessageId()`, PHP `$thread->previousMessageId()`).

Settle the tool set early. `thread.update(...)` changes fields for all subsequent turns without making a request, but it can't swap tools mid-conversation: once a response exists, the helper refuses a turn whose `system` or `tools` differ, and the API rejects a changed fixed field (one that must match the value stored with the thread).